**Q: I'm new to humanitarian work. Why does Prosper Global care so much about how fast and how accurately a feedback report gets graded? Surely it gets read eventually?**

Nayid Orozco, AI Solutions and Delivery Manager at Prosper Global, argued that a delay or a wrong grade harms a real person. Speaking about CARM, the organization's Community Accountability Reporting Mechanism, he said that when a serious report sits unread in a queue, or is logged as routine when it should have been escalated, "We have let down someone who took a risk to speak up, and we may have left a protection issue unaddressed." In his view, accountability depends on the person trusting that the organization hears the concern, acts on it, and reports back in a timely manner. He summed it up this way: "Speed and correct severity grading are the difference between a mechanism that protects people and one that just collects forms."